An engineer maintaining an internal catalog of the APIs used by a game studio's tooling is filling in a standard row for the multi-agent level-testing bot. The template has columns for data handling status and covered endpoints, and she wonders whether each sub-feature needs its own lookup.

For HIPAA, one answer covers them all. Claude Managed Agents (beta, header `managed-agents-2026-04-01`) is not eligible for HIPAA, and that status applies to all Managed Agents sub-features. Session threads, the per-agent threads of a multiagent session, are included.

The endpoints that this data handling status applies to are:

- `/v1/agents`
- `/v1/sessions`
- `/v1/environments`

In the zero data retention (ZDR) column, the entry is also not eligible, except for self-hosted Managed Agents under Legacy ZDR.